# Step 1 of the Claude Code Migration Kit: the map and the rules

The first of the six steps in the Claude Code Migration Kit produces three artifacts. They are built in parallel and audited together.

The **rulebook** begins as `templates/RULEBOOK.md` and is copied to `migration/RULEBOOK.md` in the target repo. It settles, once, every decision a translator could make two ways. Its meta-rule reads: "if two agents could answer differently, it goes in the rulebook." The user drafts it in a conversation with Claude. Agents then survey the codebase for facts such as "how many struct fields" or "how many uses tree-wide", and adversarial reviewers audit the result, each assigned one mistake class. The kit's README notes that its own prompts are reconstructions reviewed against real production migrations, and that in Bun's 1M+ line Zig→Rust port the actual "prompt" was a 576-line rulebook (PORTING.md) and a one-sentence kickoff.

The **dependency map** comes from `scripts/depmap_*.py|.mjs` together with `prompts/01`. A deterministic script produces it, not agent judgment. It orders the work and finds cycles at two levels: file granularity and the target language's package granularity. The second level matters because Bun's port had a clean file graph and still hit ~16K compile errors from package-level cycles nobody had checked.

The **gap inventory** is built with `prompts/02` and `templates/inventory.tsv`. It is a single flat table listing every site where the target language demands something the original language let developers keep in their heads, such as ownership, lifetimes, nullability and interface contracts. Nobody reads it top to bottom; implementers grep it.